A deprecated Claude model is one that remains functional but that Anthropic no longer recommends. Requests to it continue to work until its retirement, yet deprecated models are likely to be less reliable than active models, which are the fully supported and recommended ones. Anthropic's advice is to move workloads onto active models in order to maintain the highest level of support and reliability.